**By reference or by value in compaction `tool_changes`**

A full tool definition can appear on only one kind of entry in the `tool_changes` of a `compaction` block, the summary block of the beta Messages API (compact-2026-09-04 beta). Tools made available may be described by value with a `tool_definition`, and that happens in `tool_addition`. Withdrawn tools are only pointed to: by name with `tool_reference`, by server and name with `mcp_tool_reference`, or by server with `mcp_toolset_reference`. Those three references are the only options for `tool` in a `tool_removal` entry.